**Still interrupted after doing everything right**

A sales operations manager keeps the Claude panel fixed in place during inbox cleanup, but now and then the work halts anyway. She wants to know what to avoid while it runs.

In Claude for Outlook, the add-in that brings Claude into Outlook, pinning the pane with the pin icon at its top keeps it open between emails. Four actions can still stop Claude:

- Pinning the pane while Claude is working.
- Opening a draft, such as a reply, forward, or new email.
- Switching folders.
- Selecting an email whose sensitivity label is blocked or cannot be checked, if her organization blocks labels.

She should pin before sending the request and hold off on drafts and folder changes until Claude finishes. Once stopped, Claude does not continue by itself, so she would have to send the request again.